**First check for a missing `auto mode server check` line**

A Claude Code self-hosted runner uses the `auto mode server check` log line to report whether auto mode's server-side review reached a session. When that line is missing, start with the session: confirm that it ran the test command in auto mode, and that it did so on Claude Code v2.1.341 or later. The runner needs that version or later too. Self-hosted environments are in public beta on Team and Enterprise plans, and the wording of the log line can change in any release.